On the Claude API, Microsoft Foundry (hosted on Anthropic), or either version of Claude Models on Google Cloud (Anthropic managed or Google managed), the widest model coverage for discounted refusal retries is available. It spans Sonnet in versions 5.6 and 5.5, Opus in 5.6, 5.5 and 5, Mythos in 5.2 and 5.1, and Fable in 5.2, 5.1 and 5. Those ten Claude models make up the full list for fallback credit, which is in beta through the Messages API.